**I called `interrupt()` in my Agent SDK app and got `error_during_execution`. Did I break the session?**

That result is expected. When you call `interrupt()` during a response, on the TypeScript `Query` object or the Python `ClaudeSDKClient`, the response ends with a result message whose `subtype` is `error_during_execution`. The session stays open. If you interrupt a long essay and then ask a short question, the first result reads `error_during_execution`, and Claude answers the second message in the same session.

TypeScript has one catch: when the error result ends the last response, the loop over `query()` yields it and then throws. It doesn't throw while your prompt generator still has messages to send.